From a terminal, removing a certificate from the set Anthropic trusts for a tunnel takes a single bodyless request:

```bash
curl https://api.anthropic.com/v1/tunnels/$TUNNEL_ID/certificates/$CERTIFICATE_ID/archive \
    -X POST \
    -H 'Content-Length: 0' \
    -H 'anthropic-version: 2026-10-21' \
    -H 'anthropic-beta: mcp-tunnels-2026-06-22' \
    -H "Authorization: Bearer $ANTHROPIC_API_KEY"
```

Set `TUNNEL_ID` to a `tnl_...` ID and `CERTIFICATE_ID` to a `tcrt_...` ID beforehand. If this is the tunnel's last non-archived certificate, MCP traffic is refused until a new one is added. The command calls Archive Tunnel Certificate in the Claude API's Tunnels API, a research preview.